# Worked example: the first run of a Long-Horizon Coding Agent deployment

Suppose you have forked Anthropic's Long-Horizon Coding Agent demo, an autonomous agent system that builds applications from GitHub issues, and your target repository is `myorg/myapp`. The demo was made for AWS re:Invent 2025 and its repository is now archived. This walkthrough applies the first-run steps from the checklist in its LEARNINGS.md.

Two pieces of setup matter before starting. The repository needs three labels: `agent-building` in yellow, `agent-complete` in green and `tests-failed` in red. The repository variable `AUTHORIZED_APPROVERS` also needs to hold the GitHub usernames, separated by commas, that are allowed to approve an issue with a rocket reaction.

The run then proceeds in four steps.

1. Run `make reset`. LEARNINGS.md warns that this target uses `GITHUB_REPO` to close issues and delete branches, so leaving the original default in place would affect the wrong repository.
2. Create an issue on `myorg/myapp`. Assume that it is issue number 1.
3. Add a 🚀 reaction to it from an account listed in `AUTHORIZED_APPROVERS`.
4. Start the "Agent Builder" workflow for that issue:

```bash
gh workflow run "Agent Builder" --repo myorg/myapp -f issue_number=1
```

Now watch the labels. The sign to look for is the yellow `agent-building` label persisting beyond 30 seconds. If it instead flips to the green `agent-complete` label within 7 seconds, the checklist sends you to the debugging tip in Part 2 of LEARNINGS.md.